**Send approval in outreach-composer**

The outreach-composer skill in Anthropic's small-business plugin calls sending email under the owner's name "the highest-consequence action in this skill." Claude is told never to send without an explicit yes for that specific batch. Before asking, it must state exactly what will happen: how many messages, to whom, on what schedule, and from which account. Approving message one does not approve the sequence. Follow-ups are either confirmed separately or set to draft so the owner can release each one.